**Can we turn on ZDR for a customer now and catch up on the eligibility work next quarter?**

Generally, no. On the Claude models that the check covers, a platform has to complete the eligibility steps before it offers zero data retention (ZDR) to an end customer, meaning one of its own customers.

There's a single exception: Anthropic may have given you a later date for a specific model. If so, finish the steps for that model by that date. The later date belongs to that model alone, so other covered models keep the default rule. Also, don't assume that every task moves with it. You might still need to accept the Platform Zero Data Retention terms before the later date arrives.